**I just installed the Common Room plugin. Do I have to type the exact skill name to get my weekly briefing, or can I ask normally?**

You can ask normally. The description of the `weekly-prep-brief` skill in the Common Room plugin lists several trigger phrases: "weekly prep brief", "prepare my week", "what calls do I have this week" and "Monday prep". It also names any weekly planning request as a trigger, so the listed phrases are examples and not the only wording that works. Once triggered, the skill produces a briefing for all of your external calls in the next 7 days.